An observability platform that shows no spans from the Claude API may not be connected to the workspace making the requests. Two things are worth checking. First, the workspace has to be covered by a destination, the OpenTelemetry setting that holds your OTLP endpoint and its credentials, and that destination has to be enabled. Second, if you only just added the workspace to the destination, allow up to a minute for its spans to arrive.